Twenty-four hours is a threshold that matters when working out which key encrypts data on Claude Platform. If the data's time to live (TTL) falls below it, Anthropic's key is used in place of the customer's. Data that isn't at rest is handled the same way, and cache illustrates this category. These are limits on customer-managed encryption keys (CMEK), which protect at-rest data only.